Pulling a payslip, raising a helpdesk ticket, regularizing attendance, looking up a balance, or putting in a request for leave or WFH (work from home): an employee can do any of these from Claude when the Darwinbox HR platform is connected. The Claude marketplace listing for the Darwinbox plugin attributes these employee tasks to Darwinbox's MCP server. Which tools a given employee sees depends on what the organization has enabled.